At an architecture studio, the developer who packaged the firm's project-brief conventions for Claude phrases every request the same way and always works on office buildings. He suspects his habits are hiding problems that colleagues would hit.

Team feedback on an Agent Skill, the Claude Platform feature he used, addresses exactly that: gaps in the author's own usage patterns. The method has three parts. He shares the Skill with teammates and observes how they use it. He asks them, "Does the Skill activate when expected? Are instructions clear? What's missing?" He then incorporates the answers into the Skill.

Suppose a residential designer reports that the Skill never activated for her request. Claude uses a Skill's `name` and `description` when determining whether to trigger it, so he checks that both clearly state what the Skill does and when it should be used.